**The session `users` endpoints of the Zoom Video SDK API**

`/videosdk/sessions/{sessionId}/users` is the root of four GET endpoints that expose participant data in the Zoom Video SDK API. The root lists a session's users. `users/qos` lists QoS (quality of service) for the session's users, `users/{userId}/qos` returns it for one user, and `users/sharing` returns sharing/recording details.

```
GET /videosdk/sessions/{sessionId}/users
GET /videosdk/sessions/{sessionId}/users/qos
GET /videosdk/sessions/{sessionId}/users/{userId}/qos
GET /videosdk/sessions/{sessionId}/users/sharing
```